**`/claude-security continue the scan`**

This request tells the Claude Security plugin for Claude Code to pick up an in-session scan that stopped before its report was written.

```text
/claude-security continue the scan
```

Enter it in the same session that ran the scan, and resume that session first if you closed it. Your checkout has to stay unchanged, and so does the scan's results directory, `CLAUDE-SECURITY-<timestamp>/`. One case is excluded: when the session reports that safeguards stopped one of the scan's agents, continuing is not possible and you start a new scan.